Getting near real-time quality telemetry flowing from Zoom begins with a request to Zoom sales, who add the feature to the account. The app then subscribes to the relevant events under its Event Subscriptions, and finally the webhook endpoint handles what arrives. This three-step sequence is how the partner-built Zoom plugin, found in Anthropic's knowledge-work-plugins repository, describes setting up monitoring with Zoom's Quality of Service Subscription (QSS).